`user_actor` is the `actor` type that points to a person in an `org_security_control_attestation_updated` activity from Anthropic's Compliance API Activity Feed. When the activity's `action` is `attested`, this actor is the person who attested, meaning who recorded a statement about a security control, and `created_at` is the time they did so.

```json
{
  "created_at": "2026-10-20T15:04:00.220114Z",
  "actor": {
    "type": "user_actor",
    "email_address": "priya@example.com",
    "user_id": "user_01WxYzAbCdEfGhJkMnPqRsTu",
    "ip_address": "192.0.2.34",
    "user_agent": "Mozilla/5.0..."
  },
  "action": "attested"
}
```